**Q: My validator expects project IDs on Claude Compliance API remote sessions to start with `claude_proj_`, but I'm seeing `chan_`. What is that?**

Both prefixes are valid. On a remote session, returned for Claude Enterprise organizations, `claude_project_id` is the ID of the claude.ai project the session belongs to. It starts with `claude_proj_`, or with `chan_` in the new projects experience, so your validator should accept either.

It should also accept `null`, which appears when the session is not in a project. In the remote session list, a `null` doesn't prove the session was never in one: the field can also be `null` for a session that remains after its project in the new projects experience is deleted.